Artifact presence is a Claude setting that shows users who else in their organization has an artifact open, together with live activity in it. Owners turn it on or off in Organization settings > Artifacts. Team and Enterprise plans both have it on by default. The setting takes effect only while Artifacts itself is turned on for the organization.